Drivers using a hands-free parking finder say the assistant leaves an awkward pause before it answers. Kwame, who built it on the Claude API, has been timing replies with his phone's stopwatch and cannot tell whether his tweaks help.

The delay between a request and its response is latency, and Claude Platform has a Reduce Latency page about it. The page lists ways to reduce latency and explains how to measure it, so Kwame can replace the stopwatch with the documented method, record a starting figure, and then try the listed techniques against it. He can pull the page as Markdown:

```bash
curl https://platform.claude.com/docs/en/test-and-evaluate/strengthen-guardrails/reduce-latency.md
```

If he also wants to compare models on speed, the Claude Models Overview page at `https://platform.claude.com/docs/en/about-claude/models/overview.md` gives comparative latency for all Claude models.